Each Friday, the maintainer of a board-game rules assistant adds up Claude API costs in a spreadsheet, ready to switch the service off by hand if the total passes what the hobby budget allows. He is also unsure what ceiling the platform itself applies.

One Claude Console page handles both matters. Under Spend limits, at `platform.claude.com/spending/spend-limits`, an organization can view its monthly spend cap, which is the most it can spend on the API each calendar month, and can set its own spend limit.

To set one, he clicks **Adjust limit** or **Set limit** next to the organization's **Monthly spend limit** and enters a value. The value cannot exceed the current tier's cap. When usage reaches a limit set this way, requests return HTTP 400 with error type `invalid_request_error`.